An IT administrator at a logistics company is rolling out Claude Code to laptops whose traffic passes through a corporate proxy. The proxy's certificate authority is already installed in each operating system, and he asks what extra setup Claude Code needs.

From Claude Code 2.1.101, none is needed for this. That version added trust of the OS CA certificate store by default. A CA, or certificate authority, issues the certificates used to verify TLS connections, and the OS store is the operating system's collection of trusted ones. Because Claude Code trusts that store, enterprise TLS proxies work without extra setup.

The default can be turned off. To use only the bundled CAs and leave the operating system's store out, he sets this environment variable:

```
CLAUDE_CODE_CERT_STORE=bundled
```